A computer science student named Priya is halfway through her own platformer. Her character's jump has stopped working, an error message keeps appearing, and part of her project is written in C# alongside an add-on she installed. She wonders whether a game-building plugin only helps people starting from scratch.

The Godot Game Design plugin in the Claude marketplace includes a component called `godot-game-design` whose stated scope covers her case. Its description says to use it when someone wants a game, a mechanic or a script made with Godot or GDScript, when someone asks how to do or fix something in a Godot project, and when someone pastes GDScript or a Godot error. It adds that this holds "also with C# or an add-on." Priya can paste the error or her script, or ask how to fix the jump, and each of those requests falls within the described use.